A graduate researcher named Yuki left her literature-search server running overnight. By morning the conversation had cycled through search, result, search again, for hours without finishing. She wonders whether her server or the client app should have stopped it.

Her setup uses tools in Model Context Protocol (MCP) Sampling: the server sends a `tools` array, the client's LLM stops with `stopReason: "toolUse"`, the server returns results, and the conversation continues. For these tool loops the 2026-07-28 specification says both the client and the server SHOULD implement iteration limits. Yuki's server should cap how many rounds it runs, and the client should enforce a cap of its own. Tool-enabled requests go only to clients that declare the `sampling.tools` capability.

Sampling itself is deprecated from protocol version `2026-07-28`. New implementations SHOULD NOT adopt it, and existing ones SHOULD migrate to integrating directly with LLM provider APIs.